An oncology investigator expects that a few patients will be randomized and then withdraw consent before taking anything. He would like his main efficacy result to leave them out and wants to know whether a protocol can do that.

The clinical-trial-protocol skill in Anthropic's anthropics/life-sciences repository offers the Modified Intent-to-Treat (mITT) population, used if applicable. It consists of all randomized participants who received at least one dose of study intervention. Those who were randomized but never dosed are excluded, and consent withdrawal before dosing is the skill's own example.

The mITT population serves as a supportive efficacy analysis, or as the primary efficacy population if the protocol specifies that. Making it primary carries a condition: the choice must be justified in the protocol. The skill's sample rationale is "Participants never dosed have no opportunity to benefit." The investigator would name mITT as primary and write that justification in Section 9.3.